Some interactive connectors, which are connectors that render live apps in Claude, can also open a tool's site within Claude. Once the site is open, the user can make changes directly or ask Claude to make them. The developer of each connector decides which views and actions to support, so the experience varies by connector. These full-site views are rolling out on the web and in Claude Desktop to accounts with the new Claude experience and aren't available on Claude Mobile yet.